The Zoom Meeting SDK for Web, which embeds Zoom meetings in web applications, has three prerequisites according to the Zoom plugin's Meeting SDK web reference. The first is Meeting SDK credentials from the Zoom Marketplace at marketplace.zoom.us, where sign-in is required. The second is an SDK Key and Secret. The third is a modern browser, with Chrome, Firefox, Safari and Edge named as the options.